The `display` key inside the `thinking:` array of the Anthropic PHP SDK determines whether Claude's thinking text appears in the response. Its default is omitted on Fable 5/5.1/5.2, Mythos 5/5.1/5.2, Opus 4.7+ and Sonnet 5+, which leaves the thinking text empty. Visible text on these models is opt-in, and a request asks for it with the value `'summarized'`:

```php
thinking: ['type' => 'adaptive', 'display' => 'summarized'],
```